A real estate agent wants a short clip of a person speaking one line in a sunlit living room and is unsure how to order the request. The QuickDesign skill in anthropics/claude-plugins-community supplies a compact prompt skeleton for Sora 2 Image-to-Video (`sora2-i2v`):

```
<scene description with subject + setting + lighting + mood>.
The person says: "<verbatim quoted speech>".
No music score. No subtitles or on-screen text.
<aspect ratio> format.
```

The agent fills the first line with who is shown, where, in what light and mood. The spoken sentence goes word for word inside the quotation marks. The third line stays because the skill says Sora 2 can still layer music and can hallucinate subtitles. The last line takes the aspect ratio followed by `format.`, and the supported ratios are in QuickDesign's model registry.